**`Sandbox unavailable: socat is required for Linux sandbox networking`**

`claude-science serve` stops with this error when socat isn't installed in a system folder. The Claude Science desktop app (now closed) doesn't search PATH for it. Install socat with your distribution's command:

```bash
# Ubuntu or Debian
sudo apt-get update && sudo apt-get install -y curl bubblewrap socat
# Fedora or RHEL
sudo dnf install -y curl bubblewrap socat
# Arch
sudo pacman -S curl bubblewrap socat
```

Without administrator access, approving your own copy lets the app start. Until socat is in a system folder, though, code that Claude runs has no network access, and environment setup fails with `Package downloads are being blocked by network policy`.